The readiness check for Claude Desktop on third-party (3P) is a standalone program that confirms a device can run Claude's virtual machine for tasks. It verifies working hardware virtualization and, on Windows, the Virtual Machine Platform optional feature, along with the macOS and Windows system requirements. On Linux (beta), it verifies the CPU architecture and the packages and device access that the virtual machine needs. It doesn't check the Linux distribution or its version.